After a reorganization, the usage dashboard at an architecture practice shows a row with numbers but a blank team label. The engineer who maintains it had used team names as the lookup key, so that row no longer lines up with earlier months.

Her dashboard reads the Claude API's List User Activity endpoint (`GET /v1/organizations/analytics/users`) with `group_by[]=rbac_group_id`. In those responses, `rbac_group_name` is the resolved display name of the RBAC (role-based access control) group, returned alongside `rbac_group_id` when name resolution is available. It is null if the group has been deleted or its name could not be resolved.

The fix is to key the dashboard on `rbac_group_id`, which remains the stable key, and to treat `rbac_group_name` as a label, with a fallback such as the id when it is null. The endpoint needs a Claude Enterprise plan and a `read:analytics` API key.